On a wall screen in a print shop, the owner wants a running ticker showing artwork coming in, finished proofs being fetched and old jobs being cleared out. The shop's tool calls Claude's Files API with a Developer API key, and the developer needs event names to build the ticker around.

The Activity Feed of the Compliance API labels three file operations:

| Ticker line | Request | Activity type |
| --- | --- | --- |
| Artwork added | `POST /v1/files` | `platform_file_uploaded` |
| Generated proof fetched | `GET /v1/files/{file_id}/content` | `platform_file_content_downloaded` |
| Job cleared | `DELETE /v1/files/{file_id}` | `platform_file_deleted` |

The same entries are recorded for operations from the Claude Console or a CLI sign-in. They are written only while the organization's Compliance API is on, so the developer gets it turned on first and then maps each activity type to a ticker line.